**Safe to delete the old bucket after cutover?**

*Pointed our self-hosted Claude Managed Agents server at a new Files API store last week. New uploads work. Can I tear down the previous one?*

Keep it. The file store is the bucket or directory that holds the contents of files, and each file remains in the store where the server first put it. Changing the configured store doesn't relocate what was already there, so the previous store still holds your earlier files.

A database backup won't stand in for it either, because that backup doesn't include file contents. If the previous store is a bucket, leave the server's access to it in place so that the server can go on reading those files. The Files API is a preview feature on self-hosted servers.